**How to answer a custom tool call from a Go application in Claude Managed Agents**

In Claude Managed Agents, a custom tool is one that your application executes. The agent asks for it by emitting an `agent.custom_tool_use` event in the session, and your code replies with a result event. In the Go SDK these calls live under `client.Beta`.

*Step 1: read the permission.* Look at the event's `evaluated_permission` before doing any work. When it is `ask`, the call has to be confirmed before the tool runs. When it is `deny`, do not execute the tool and do not send a result for it.

*Step 2: keep the event's ID.* The reply refers to the call through `CustomToolUseID`, which holds the ID of the `agent.custom_tool_use` event itself, a value shaped like `sevt_abc123`.

*Step 3: send the result.* Results travel through `client.Beta.Sessions.Events.Send`, wrapped in the `OfUserCustomToolResult` variant of the event union:

```go
_, err = client.Beta.Sessions.Events.Send(ctx, session.ID, anthropic.BetaSessionEventSendParams{
    Events: []anthropic.BetaManagedAgentsEventParamsUnion{{
        OfUserCustomToolResult: &anthropic.BetaManagedAgentsUserCustomToolResultEventParams{
            CustomToolUseID: "sevt_abc123", // ID of the agent.custom_tool_use event
            Content: []anthropic.BetaManagedAgentsUserCustomToolResultEventParamsContentUnion{{
                OfText: &anthropic.BetaManagedAgentsTextBlockParam{Text: "All 42 tests passed."},
            }},
        },
    }},
})
if err != nil {
    panic(err)
}
```

Two slices appear in that call. `Events` holds `anthropic.BetaManagedAgentsEventParamsUnion` values, here a single tool result. `Content` holds `anthropic.BetaManagedAgentsUserCustomToolResultEventParamsContentUnion` values, and a plain text answer fills the `OfText` field with a pointer to an `anthropic.BetaManagedAgentsTextBlockParam`. In real code, the literal ID is replaced by the ID of the event you received, and the text by your tool's output.